**`data`, `next_page` and `prev_page` in a List Sessions (Amazon Bedrock) response**

`data`, `next_page` and `prev_page` are the top-level fields of the JSON object that List Sessions, the beta Claude Managed Agents endpoint on Amazon Bedrock, returns with status 200. `data` is the array of sessions. The other two are opaque pagination cursors whose values begin with `page_`. With the sessions left out, the shape is:

```json
{
  "data": [],
  "next_page": "page_N",
  "prev_page": "page_N"
}
```

`next_page` is null or omitted when no more results exist, and `prev_page` is null or omitted on the first page.